**Common questions about Anthropic Interviewer**

**What is Anthropic Interviewer?**
It is a survey tool for research, powered by Claude. It holds detailed user research interviews automatically, and it does so at scale.

**I use the Anthropic API. Is Anthropic Interviewer available to me there?**
Not currently. The Anthropic API and Claude for Work are commercial products, and Anthropic Interviewer is not currently available for Anthropic's commercial products. The plans that it runs on are Claude Free, Claude Pro and Claude Max.

**Why does Anthropic want my answers?**
There are two reasons. Interview responses show Anthropic what its users want and need, and they add to the data used to analyze how AI affects society and the economy.

**Is this the tool that studies conversations with Claude?**
No, that is a different tool. Anthropic's automated AI analysis tool analyzes patterns within conversations with Claude. Anthropic Interviewer was built as a complement to tools of that kind.

**Does Anthropic Interviewer handle personal data?**
Yes, and Anthropic explains the handling by period. One explanation covers the personal data that Anthropic Interviewer processes for interviews completed after March 23, 2026. A separate explanation covers the personal data that it may have processed for interviews completed in December 2025. A participant uses the completion date of the interview to know which of the two applies.